`build-zoom-contact-center-app`, the Zoom Contact Center reference skill in the partner-built Zoom plugin for Claude, declares ten trigger phrases in the front matter of its `SKILL.md`. They range from product names to engagement, campaign and callback terms:

```yaml
triggers:
  - "contact center sdk"
  - "zoom contact center"
  - "zcc"
  - "engagement context"
  - "engagement status"
  - "campaign sdk"
  - "scheduled callback"
  - "getengagementcontext"
  - "onengagementstatuschange"
  - "zoom contact center app"
```